**Async tools, Claude API: which models?**

Fourteen models support async tools through the Messages API on the Claude API. Async tools let your application answer a slow tool call with a `tool_result` whose `status` is `"running"` and send the outcome later. By family, the supported models are:

- **Fable:** Claude Fable 5.2, Claude Fable 5.1, Claude Fable 5
- **Mythos:** Claude Mythos 5.2, Claude Mythos 5.1, Claude Mythos 5
- **Opus:** Claude Opus 5.6, Claude Opus 5.5, Claude Opus 5, Claude Opus 4.8
- **Sonnet:** Claude Sonnet 5.6, Claude Sonnet 5.5, Claude Sonnet 5
- **Haiku:** Claude Haiku 5.5

Claude Opus 4.8 is the only 4.x model on the list. Some other platforms, such as Amazon Bedrock, support fewer models.